**Private questions without the tag**

Tomás, an accountant closing out the month, sends Claude a dozen quick questions a day in a private Slack conversation between just the two of them. He keeps a text shortcut that pastes `@Claude` in front of each one, worried that a bare message will be skipped.

The shortcut isn't needed. In a one-to-one DM, Claude Tag always replies without an @-mention, because every message there is already addressed to Claude. Tomás can type his question and send it.

That guarantee belongs to one-to-one DMs. If he writes in a group DM that includes Claude and a colleague, Claude Tag replies to untagged top-level messages only sometimes. Top-level channel messages under the default **How Claude participates** setting also get a reply only sometimes, and including `@Claude` there guarantees one.